**Q: Where are the settings for Claude in a Slack channel? There's a "Configure" thing under its messages, but what does it do?**

That is the way in. In Claude Tag, which adds Claude to your team's Slack workspace as a member, Configure appears under each of Claude's replies, and selecting it opens the channel's settings. Any of Claude's replies in the channel will do, since each one carries the option. Note that it leads to settings for the channel and is a different action from steering the current task. To give Claude more context or redirect what it is doing, reply in the thread, where Claude reads every reply with no new tag.